`claude plugin marketplace add` registers an author's own marketplace, a JSON catalog of plugins, with a user's Claude Code. The user runs it once from the shell. Its argument can be a GitHub `owner/repo` shorthand, a URL, or a path. After that, `claude plugin install` installs a plugin identified as `name@marketplace`. Authors swap in their own repository and names when passing these to users:

```bash
claude plugin marketplace add your-org/your-marketplace
claude plugin install deploy-helper@your-marketplace
```